The Sentry hosts `sentry.io`, `*.sentry.io`, and `*.ingest.us.sentry.io` receive crash and error reports from Claude Desktop versions earlier than 18.19841.0. In a third-party (3P) deployment, keep them allowed on the perimeter firewall until every device has updated. Claude Desktop 18.19841.0 and later send these reports to `claude.ai`, so blocking the Sentry hosts has no effect on reports from those versions. Setting `disableEssentialTelemetry` to `true` is what stops the reports.